# Design note: mapping PHI in a HIPAA-ready Claude API application

This note is for applications that process protected health information (PHI) through a HIPAA-enabled Claude API organization under a Business Associate Agreement (BAA). PHI includes any health information that identifies an individual. Each piece of data the application touches can be sorted into one of four groups.

**Where PHI typically appears.** The usual locations are message content (prompts and Claude's responses), attached files such as images and PDFs, and the file names or metadata associated with message content.

**Where PHI is not expected.** The BAA treats four kinds of field as free of PHI: workspace names, user information (name, email, phone number), billing data, and support tickets. A workspace could be named for its function, such as "intake-summaries".

**Where PHI is prohibited.** JSON schemas used with structured outputs, or with tools declared `strict: true`, need separate care. The API compiles them into grammars that constrain output, and those grammars are cached separately from messages without the same PHI protections. No property name, `enum` value, `const` value, or `pattern` regular expression may contain PHI. Schemas should describe shape alone, and patient-specific details should travel only in message content, which HIPAA safeguards protect.

**Where Anthropic's coverage ends.** Data processed by an external tool or service connected to the application is a third-party integration and is not covered. Hosting matters too. If the design routes requests through Amazon Bedrock or Claude Models on Google Cloud (Google managed), Anthropic's HIPAA readiness does not apply, and the compliance documentation of that partner-operated platform is the reference.